**Telling a slow tool from a slow model**

When a Claude agent takes a long time on an eval task, the delay might come from the model or from a tool that it called. One number for the whole episode cannot say which. The eval can answer the question only if it logged timing, along with tokens and cost, for every individual model call and every individual tool call. That finer record is the per-call breakdown, and agentic evals should keep it.